Ad budgets above $100M under management by the end of 2025, together with tenfold (10x) revenue for that year, were the projections of a Claude customer working in advertising automation. The company making them was Advolve, a B2B Service-as-a-Software business. Anthropic's customer story reports these numbers as what Advolve projected and anticipated for 2025, not as confirmed outcomes.